**Project tags (beta) on Claude Enterprise plans**

Project tags are a beta feature of Claude Enterprise plans used to track spend by cost code. An organization can require them, and in that case anyone creating a project sets a value for each required tag as part of setup. Both the tag names and the tag values are visible to all users in the organization, so keep sensitive information out of them.